The organizers of a city marathon run a patchwork of software: registration in PHP, the results site in TypeScript, the timing feed in Rust. Each piece will call the Claude API with an Okta identity, and the volunteer developers cannot find the Python setting they saw in a colleague's prototype.

Every Anthropic SDK takes the Okta token for Workload Identity Federation (WIF), the exchange of an Okta JWT for a short-lived Anthropic access token, under its own name:

| SDK | Where the Okta token goes |
|---|---|
| Python | `identity_token_provider` |
| TypeScript | `identityTokenProvider` |
| PHP | `identityProvider` |
| Rust | `.identity_token()` |
| Go | `option.WithFederationTokenProvider()` |
| Java | `IdentityTokenConfig` |
| C# | `IdentityTokenProvider` |

Registration uses `identityProvider`, the results site `identityTokenProvider`, and the timing feed `.identity_token()`. Where the option takes a token provider, the SDK invokes it whenever the Anthropic token approaches expiry, so it should return a fresh Okta token on each call.